An accessibility auditor crawls a client's website and feeds Claude issues as it finds them. The final report once omitted the missing alt text from the first 40 pages. The cause was an overwrite that happened after the app dropped a truncated response.

The auditor uses async tools on the Claude Messages API. Its interim findings travel as a progress update: a later `tool_result` for the call, with output and `status: "running"`. When Claude's response is left out of `messages`, the message holding that update is still last, and it can contain only one result per call. Overwriting loses the update's output. The fix is a replacement block with both outputs and the new result's `status`, whether that result is running or final:

```json
{ "type": "tool_result", "tool_use_id": "toolu_06", "status": "running", "content": "Pages 1-40: 12 images lack alt text\nPages 41-80: 3 low-contrast buttons" }
```